A data engineer at an online grocer opens his dashboard on Monday and finds no new spans. Before digging into the collector, he wants to know whether Anthropic is still sending anything to it.

The `state` attribute answers that. It belongs to `anthropic_beta_telemetry_destination`, the data source for OpenTelemetry destinations in the public-beta Anthropic Terraform provider, and it shows whether the destination receives deliveries. It has two nested read-only attributes, `enabled` and `disabled`.

```hcl
data "anthropic_beta_telemetry_destination" "orders" {
  destination_id = "tdst_..."
}

output "state" {
  value = data.anthropic_beta_telemetry_destination.orders.state
}
```

Terraform does not change `state`. The attribute lets him see that a destination is disabled, but a normal apply won't switch it back on. To enable a destination again after the API disables it, he uses the Console or the API.